**Q: I assumed a replacement KMS key only has to trust our IAM roles. Is anything else needed in the key policy?**

We're changing keys on an Amazon S3 bucket that serves as customer-owned storage for Claude Platform's Enterprise Frontier Safeguards (beta), with roles from our own tooling.

**A:** The roles aren't enough. Amazon S3 itself must be allowed to call `kms:GenerateDataKey` in the new key's policy. S3 Inventory relies on that permission to deliver its daily reports. You have a model to follow: the key policy in the setup file you get from Anthropic already grants it, so give the new key's policy the same permission. Do this before you set the bucket's default encryption to the new key and register the bucket again.